Prompt v2 in Claude Academy's illustrative prompt evaluation example adds one instruction after the `{question}` placeholder of the Python template:

```python
prompt = f"""
Please answer the user's question:

{question}

Answer the question with ample detail
"""
```

Prompt v1, without that last line, averaged 7.66 on the grader's 1-to-10 scale. In the example, v2 averaged 8.7 on the same evaluation process, which indicates that the added guidance helped produce better responses. The numbers illustrate the method and are not a benchmark for any particular Claude model.